Where does the caching setting go if you want the Claude API to handle prompt caching automatically? It goes at the outermost level of the request, the same level that holds the model ID, the token limit, the system prompt and the conversation. In the TypeScript SDK, those fields of `client.messages.create` are `model`, `max_tokens`, `system` and `messages`, and the one to add next to them is `cache_control`, set to `{ type: "ephemeral" }`.

```typescript
const response = await client.messages.create({
  model: "claude-opus-5-6",
  max_tokens: 16000,
  system: largeDocumentText,
  messages: messages,
  cache_control: { type: "ephemeral" },
});
```